A museum's visitor-services assistant, built on the Claude API, carries 18 packaged procedures. Lately a question about group tours gets the membership procedure, and the accessibility procedure sometimes isn't used at all. The developer is puzzled, since no request limit has been exceeded.

The procedures are Agent Skills, and the API's hard cap of 20 Skills per request isn't the only ceiling. The practical one is recall accuracy, meaning how reliably Claude selects the right Skill. Each Skill's metadata, its name and description, sits in the system prompt and competes with the others for attention. With too many active at once, Claude might choose wrongly or miss a relevant Skill entirely. The general guideline is to limit how many Skills load simultaneously, so the museum's developer should measure recall with an evaluation suite and stop adding Skills where performance degrades.